A Zoom OBF (On-Behalf-Of) token, which ties a Meeting SDK bot to a user present in the meeting, is obtained in two steps, as described in the partner-built Zoom plugin's bot-authentication reference. The app first gets an OAuth access token, the same way it would for a ZAK (Zoom Access Key) token. It then makes this request, which needs the OAuth scope `user:read:token`:

```bash
curl -X GET "https://api.zoom.us/v2/users/me/token?type=onbehalf&meeting_id={meeting_id}" \
  -H "Authorization: Bearer {access_token}"
```

The response is JSON, and the credential is in its `token` field.